**One limit on the way in, another on the way out**

Federating an AKS (Azure Kubernetes Service) pod to the Claude API through Entra Workload Identity involves a token that arrives at Anthropic and a token that leaves it. The arriving one is issued by Microsoft Entra, and its `exp` minus `iat` may not exceed the federation issuer's `max_jwt_lifetime_seconds`. The departing one is the Anthropic access token, which the SDK renews automatically. Its lifetime comes from `token_lifetime_seconds` on the federation rule, for example `600` seconds. That rule field describes only the Anthropic token and says nothing about the Entra token's lifetime.